**A teammate insists that `passthrough` user profiles won't work on Google-managed Claude and that we must use `application`. True?**

Your teammate is mistaken. A user profile, whose ID attributes Claude requests to an end customer, has an access type of either `application` or `passthrough`. On Claude Models on Google Cloud (Google managed), both values work. The same holds on Amazon Bedrock, so neither of these two platforms pushes you toward one type.

Note the exact product name, because Claude Models on Google Cloud (Anthropic managed) is a separate offering with its own setup. The statement that either access type works is about the Google managed one and Amazon Bedrock.